**Q: I've run on-call rotations for years and don't trust automatic clustering. When the On-Call Kit sorts past incidents into categories, does it force everything into a bucket with nobody checking?**

No. In Phase 1 (Mine), as walked through in the fictional web-shop example in Anthropic's oncall-kit repository, clustering only proposes failure classes, and a human reviews them. That run had 41 resolved incidents from 60 days: 33 were mined and 8 were reserved untouched as holdouts for Phase 3 (Validate). Clustering proposed five classes. The human merged "card declines" and "3DS failures" because they were one upstream pattern, and deleted a migration-era class that can't recur. The final classes were `card-declines`, `webhook-lag` and `checkout-latency`, and 6 incidents were left uncategorized.